A data engineer is loading label changes for both Claude Code sessions and recurring jobs into one warehouse table. He planned two parsers before noticing how similar the records look.

One parser can handle the tag fields of both. In the Compliance API feed at `GET /v1/compliance/activities`, `ccr_session_tags_updated` covers Claude Code sessions, and `ccr_routine_tags_updated` covers routines, which the apps also call scheduled tasks. Both report changes through the same two arrays:

- `set_claude_project_tag_key_ids` lists the tag keys whose value was set or changed.
- `removed_claude_project_tag_key_ids` lists the tag keys whose value was removed.

The entries are tagged IDs of tag keys, so his columns will hold key IDs. Both arrays are optional, and the loader must cope with either being absent. The identifier differs between the two types: sessions use `session_id` and routines use `scheduled_task_id`.